# Decision Guide: Which Check to Run in Claude Code

Claude Code includes several checks, and each answers a different question. Start from what you suspect is wrong.

**"My installation or configuration seems off."** Type `/doctor` at the Claude Code prompt. It looks for duplicate or leftover installs, `PATH` problems and unparseable settings files, and it tells you whether a newer version is available on your release channel. Claude presents its findings and asks for confirmation before it fixes anything.

**"I have too many extensions."** The same `/doctor` checkup compares unused skills, MCP servers and plugins with their context cost, and it looks for slow hooks.

**"Read-only commands keep getting denied."** `/doctor` helps here too. It offers to pre-approve those commands and to make auto mode your default permission mode.

**"I only want to inspect the install, without a session."** Run `claude doctor` in your terminal. Its installation diagnostics are read-only.

**"My instructions may be stale or contradictory."** Type `/doctor prompt-audit`, which requires Claude Code v2.1.283 or later. Instead of running the setup checkup, Claude checks your `CLAUDE.md` files, skills and other configuration for outdated or conflicting instructions.

**"I want to see my change working."** Use the bundled `/run` skill, which launches and drives your app.

**"I want confirmation that the change does what it should."** Use the bundled `/verify` skill. It builds and runs your app and does not fall back to tests or type checks.

| Subject of the check | Command |
| :- | :- |
| Setup, with fixes on confirmation | `/doctor` |
| Installation, read-only | `claude doctor` |
| Instructions | `/doctor prompt-audit` |
| The running app | `/run` or `/verify` |